OAuth-scoped tokens are one of three PagerDuty token types listed in the API reference of the `pagerduty-api` skill in Anthropic's claude-tag-plugins repository, the others being read-only account tokens and user tokens. An OAuth-scoped token specifies its scopes at creation. The reference gives two example scopes:

```
incidents.read
schedules.read
```